**Q: I'm new to this. Our Entra admin registered an app and sent me two long IDs. Where do I put them so Claude Desktop can reach Microsoft 365?**

They go on the Config page in Claude for Government. Select the **Integrations** category, expand the **Microsoft 365** card, and fill in the form, which has five fields: **Tenant ID**, **Client ID**, **Azure cloud**, **Access**, and **Optional tools**.

Both IDs come from the Overview page of the application in Microsoft Entra:

- **Tenant ID** takes the **Directory (tenant) ID**.
- **Client ID** takes the **Application (client) ID**.

Set **Azure cloud** to match your Microsoft tenant, choose permissions under **Access** (each must also be added and approved on the Entra app registration), and save the card.